The nda-review skill in Anthropic's commercial-legal plugin (claude-for-legal repository) tells Claude to begin every NDA triage report, whether GREEN, YELLOW or RED, with the work-product header from `## Outputs` in `~/.claude/plugins/config/claude-for-legal/commercial-legal/CLAUDE.md`. The header differs by user role, which is set under `## Who's using this` in the same file. Each output template marks its place with this line:

```markdown
[WORK-PRODUCT HEADER — per plugin config ## Outputs]
```